**Fixing `No module named 'audioop'` in `tau2 run`**

A `tau2 run` that stops with `ModuleNotFoundError: No module named 'audioop'` points to Python 3.13, the version that dropped `audioop` from the standard library. The crash hits every run of Sierra's tau2-bench benchmark on that version until a replacement module is installed, whereas 3.12 needs nothing extra. Anthropic's "Picking the Right Model" workshop covers the case in `TAU_BENCH_SETUP.md`, where the remedy for 3.13 users is the backport package `audioop-lts`:

```bash
pip install audioop-lts
```